**Reference card: "IAM permissions for Claude Models on Google Cloud (Anthropic managed)"**

**What it is.** An API reference page for one of the two ways to use Claude through a Google Cloud project: the offering in which Anthropic operates the Claude API.

**Address.** https://platform.claude.com/docs/en/api/claude-models-on-google-cloud-anthropic-managed-iam-permissions

**What it holds.** Three kinds of lookup share this single page:

| You want to know | Look for |
| --- | --- |
| Which IAM permissions apply to the offering | Permissions |
| Which IAM roles apply to the offering | Roles |
| Which types of audit log the offering has | Audit log types |

The title mentions only permissions, so the third row is easy to overlook. The Anthropic managed offering does have audit log types, and this page is where they are listed.

**Whose reference it is.** The words "(Anthropic managed)" in the title state its subject. Access to that offering is granted through `roles/claude.admin`, `roles/claude.user` and `roles/claude.viewer`. The other offering, Claude Models on Google Cloud (Google managed), is run by Google as part of Agent Platform and uses Agent Platform IAM roles instead.

**A caution about shared credentials.** Both offerings accept Google Cloud credentials, including Application Default Credentials. Access is still granted to each offering separately, through that offering's own roles.

**Confirming that the card applies to you.** Check the host in your request URLs. Anthropic managed traffic goes to `claude.googleapis.com`, includes your workspace ID, and ends in a Claude API path such as `.../invoke/v1/messages`. URLs ending in `:rawPredict` or `:streamRawPredict` belong to the Google managed offering.